**Which URL renews a linked customer's tokens, and with what library?**

A Python back end that already has the Anthropic SDK also has an HTTP client for token refreshes, because the SDK brings `httpx2` with it. For Linked billing, a beta feature of Claude Platform OAuth, a refresh is a POST with a JSON body to the token endpoint on `auth.claude.com`. Its full address is `https://auth.claude.com/v1/oauth/token`, which Anthropic's refresh sample keeps in `TOKEN_URL`:

```python
TOKEN_URL = "https://auth.claude.com/v1/oauth/token"
response = httpx2.post(TOKEN_URL, json=request, timeout=REQUEST_TIMEOUT)
```